**`MaxIterations` in the Anthropic Go SDK tool runner**

`MaxIterations` is a field of `anthropic.BetaToolRunnerParams` that caps how many API calls the tool runner makes. The tool runner is the Go SDK's beta helper that loops between Claude and your tools, and the cap exists to prevent runaway loops. A value of 10 stops the run after 10 API calls. The default is 0, which means no limit: the runner goes on until the model's stop reason ends the loop. A compaction response (beta `compact-2026-09-04`) is not counted against the cap.

```go
runner := client.Beta.Messages.NewToolRunner(tools, anthropic.BetaToolRunnerParams{
	// ...
	MaxIterations: 10, // Stop after 10 API calls (0 = no limit)
})
```